A message waiting for your approval in a Claude Code session is already readable by a mod, because held messages go to the mod's `session.receive` hook ahead of the approval. Messages that the session's inbound controls turn away as they arrive are different: no event fires for them at all. A hook that forwards a message with `next(e)` should expect a rejection from that call if the message ends up undelivered.